**Q: I remember revenue being the usual example of a left-skewed distribution. Is that how the `/explore-data` skill classifies it?**

It is the other way round. The `/explore-data` skill, part of the data analyst plugin in Anthropic's knowledge-work-plugins repository, names revenue and session duration as common cases of right skew, a long tail of high values. Left skew is a long tail of low values, and the skill calls it less common.

Those are two of six shapes it uses to characterize numeric columns. Normal means bell-shaped, with mean and median close together. Bimodal means two peaks, suggesting two distinct populations. Power law means few very large values and many small ones, which is common for user activity. Uniform means roughly equal frequency across the range, often a sign of synthetic or random data.